**Q: I spotted something called Zapier for Home Services in the Claude marketplace. What's it for?**

Zapier for Home Services is a plugin listed in the Claude marketplace for running the office side of a home service business. Its listing names three main tools that it works with: Jobber, Housecall Pro and ServiceTitan. It covers four kinds of office work: answering new leads, chasing open estimates, texting appointment reminders to customers and getting more Google reviews. The plugin reaches these business tools through Zapier, and the marketplace page offers an "Add to Claude" link for adding it.